**Q: Our analysts are tired of alerts that turn out to be harmless. Is there a Claude monitoring tool that considers what the user was actually trying to do?**

Dash Security takes that approach. It is a Claude Compliance API integration that provides real-time, intent-aware monitoring and policy enforcement over Claude Enterprise conversations. Dash extracts conversational intent, meaning it works out what users are actually doing with AI, and uses that to distinguish real threats from false positives and benign activity. It detects sensitive-data exposure, prompt injection, and risky behavior. The Compliance API is the interface that lets security platforms monitor Claude activity, and in a Claude Enterprise organization only the Primary Owner can enable it. Once it is on and you have an access key, follow the Dash Security setup guide.